**Claude Tag refused my channel removal, but I never turned Claude on in that channel**

Deletion protection is already off. My Terraform block for the Slack channel has no `enabled` line at all, so why would the removal fail?

**Answer:** Inheritance is a likely cause. A channel that leaves `enabled` out takes an inherited value, such as its workspace's, and the Claude Tag API usually refuses a removal while Claude is on, even by inheritance.

On the `anthropic_beta_claude_tag_slack_channel` resource, set `enabled = false` inside `settings`, together with `deletion_protection = false` outside it, and run `terraform apply`. Then delete the block and apply a second time. The exception is a restricted compliance configuration, where removal works with Claude on and `enabled` should stay unchanged. The Claude Tag API is a beta, for Claude Enterprise organizations only.